**Is output from Claude Sonnet 4.6 watermarked? We set a custom `temperature`, if that matters.**

It matters. Text generated by Claude Sonnet 4.6 carries Anthropic's text watermark, which marks AI-generated content, on supported platforms. However, when a Claude Sonnet 4.6 request sets `temperature`, `top_p`, or `top_k` to a non-default value, the resulting text might not carry it. With your custom `temperature`, you can't assume the watermark is present.

The same November 3, 2026 update covers Claude Mythos 5 and Claude Opus 4.7, whose text also carries the watermark on supported platforms. Among these three models, the sampling caveat is stated for Claude Sonnet 4.6. The Help Center article "How Claude marks AI-generated content" lists the platforms.